The Compliance API's user preferences endpoint, a beta endpoint, withholds certain members' saved instructions as of January 5, 2027. The withholding applies to some members who were part of a domain claim, and to some who started moving their personal account's data into an organization. In the endpoint's results, an affected member seems to have no instructions at all, and this remains so even after the member saves new instructions.